**Input set size for a first Claude app eval**

The input set is the collection of example cases that an eval runs a Claude-powered application against before grading each output. For a first eval, it should hold somewhere between fifteen and a hundred inputs. That range keeps the score reasonably steady while staying small enough for a person to read every case. The starting size is not final: more cases can be added to the set later.